**Habits for writing an email listener**

A handler should exit early when a message misses a basic criterion like its sender, and it should send the user a notification only when something truly matters. Each listener needs an ID that describes it and that no other listener shares. Calls to context methods, the actions such as archiving or starring that `ListenerContext` provides, should sit inside try-catch where appropriate. These four habits are among the best practices that Anthropic's email-agent demo (claude-agent-sdk-demos repository) gives Claude in its listener-creator skill.